**What reporting and org-level info can the Smartling MCP server pull?**

On the review side, the Smartling MCP server in the Claude plugin marketplace gives users access to vendor and translator assignments, word count reports and workflow details. On the organization side, it can list projects, users and accounts across the user's Smartling organization. A localization manager could ask the AI assistant to review translator assignments, pull a word count report, or list the organization's projects. Pulling a report is among the example uses that the plugin's listing names.